**Our two in-house lawyers spend half their week reading NDAs that turn out to be fine. Is there a Claude setup for this, or do we just paste each one into a chat?**

There is a documented workflow for it. Claude Academy's "NDA triage at scale" use case runs in Claude Cowork and screens each inbound NDA against your legal team's own NDA playbook, meaning the positions your team has already taken. An NDA that meets your standard on every playbook criterion is marked cleared and routed for signature. One that is off-standard somewhere produces a short list of exceptions, and only those exceptions reach counsel. Your lawyers then review the flagged clauses instead of reading every agreement that comes in. Claude Academy lists it as a 10-minute use case for legal teams.